# Code review: a `ClaudeRunnersBelowFloor` rule for five Claude Code runners

The change under review adds a Prometheus alert for a Claude Code self-hosted environment, a public beta feature on Team and Enterprise plans. The team runs a fixed fleet of five runner replicas, the processes that execute cloud sessions, in the namespace `build-runners`. The same change deletes two of the sample alerts, `ClaudeRunnerPollStale` and `ClaudeRunnerPollErrors`, as redundant.

```yaml
- alert: ClaudeRunnersBelowFloor
  expr: (count(claude_code_self_hosted_runner_info{namespace="claude-runners"}) or vector(0)) < 2
  for: 10m
  labels: {severity: critical, namespace: build-runners}
```

**Comment 1: the namespace is only half replaced.** The label says `build-runners`, while the matcher still says `claude-runners`. Both need the new name. As written, the matcher finds no runners, the expression reads 0, and the alert fires. The same thing happens when targets carry no `namespace` label, in which case the matcher and the label should both be removed. A second namespace needs its own copy of the alert.

**Comment 2: the floor fits three replicas.** The number after `<` should be about half the replica count, rounded up. A value of `2` suits three replicas, firing with one runner or none left. Five replicas call for `3`.

**Comment 3: restore the two poll alerts.** `ClaudeRunnersBelowFloor` still counts a runner that can't poll, so both sample alerts must stay loaded. `ClaudeRunnerPollErrors` is the per-pod warning for failing PollWork calls.

```yaml
- alert: ClaudeRunnersBelowFloor
  expr: (count(claude_code_self_hosted_runner_info{namespace="build-runners"}) or vector(0)) < 3
  for: 10m
  labels: {severity: critical, namespace: build-runners}
- alert: ClaudeRunnerPollStale
  expr: claude_code_self_hosted_runner_last_poll_age_seconds > 60
  for: 2m
  labels: {severity: warning}
- alert: ClaudeRunnerPollErrors
  expr: sum by (pod) (rate(claude_code_self_hosted_runner_poll_errors_total[5m])) > 0
  for: 2m
  labels: {severity: warning}
```